A former schoolteacher retaking the bar knows she loses points somewhere, but her scores feel random to her. Running `/law-student:bar-prep-questions`, a skill in the law-student plugin from Anthropic's claude-for-legal repository, gives her a way to locate the problem. The skill instructs Claude to keep a running tally of her misses at three levels: the subject, the sub-topic, and the wrong-answer trap she fell for. When the session ends, Claude is to point out any cluster it sees and propose drilling that sub-topic directly. The skill's own example of this message reads: "You missed 3 of 5 Evidence questions, all on hearsay exceptions. That's a pattern. Let's drill hearsay specifically."